Saying that users of feature X have higher retention describes a correlation, while saying that feature X causes higher retention needs more evidence. The link might run backward, with B driving A, or a third variable C might drive both, or it might be a coincidence, since spurious correlations are inevitable once enough variables are examined. Reverse causation, confounding variables and coincidence are the three possibilities that the statistical-analysis skill in the Data Analyst plugin (anthropics/knowledge-work-plugins) tells Claude to weigh explicitly whenever a correlation appears.